Museum staff use a small Ruby tool in which an agent writes wall labels for exhibits. The first version dumps every incoming event object to the terminal, and the curators cannot find the label wording among the rest.

In a Claude Managed Agents event stream, the agent's text comes in events of type `:"agent.message"`. Such an event holds the text in content blocks: `event.content` is the collection of blocks, and each block's `text` is what the curators want to read. With the Ruby SDK's `client.beta` namespace, the tool matches that one type and prints block by block:

```ruby
stream.each do |event|
  case event.type
  in :"agent.message"
    event.content.each { |block| print block.text }
  else
    # ignore other event types
  end
end
```

Here `stream` comes from `client.beta.sessions.events.stream_events(session.id)`, opened before the request was sent. The pattern is a Symbol because `.type` is a Symbol in Ruby.